Government security teams want frontier AI for cyber defense while keeping the controls that their missions require, according to an AWS executive quoted in Anthropic's announcement of November 30, 2026. The executive said that Claude Mythos 5.2 in AWS GovCloud (US) lets verified defenders find and fix vulnerabilities faster, on infrastructure that is built for ITAR workloads and that U.S. citizens operate. The speaker was Alex Martinez, whose title at AWS is Director of Global Government Solutions Architecture.